**The `claude_apps` filter with an empty value**

A `claude_apps` filter with an empty value, combined with grouping by `actor`, makes the Usage and Cost Analytics API show who has usage with no tag value. Start from a request grouped by `tags.claude_apps[cost_code]`, put `actor` in place of the tag, and add the filter. In a URL, for the tag key `cost_code`, it reads:

```
tags[claude_apps][cost_code][]=
```

Reports with chat and session tags, including this variation, are in beta for eligible Claude Enterprise organizations.